**Q: With `/financial-statements` in Anthropic's finance plugin, I assume every period type just compares against the same period last year. Is that correct?**

Only half of them work that way. The `period-type` argument of `/financial-statements <period-type> <period>`, a command in the finance plugin of Anthropic's knowledge-work-plugins repository, takes four values, and two of them bring a second comparison:

- `monthly`: a single-month P&L compared with the prior month and the prior-year month
- `quarterly`: a quarter P&L compared with the prior quarter and the prior-year quarter
- `annual`: a full-year P&L compared with the prior year
- `ytd`: a year-to-date P&L compared with prior-year YTD

So `annual` and `ytd` look back one year, while `monthly` and `quarterly` also compare against the immediately preceding month or quarter.